**Q: So I've got one Android app that both hosts and attendees will use with the Zoom Meeting SDK. Should I just switch on recording and the meeting management stuff for everybody?**

Not according to the Android Join/Start Pattern in the partner-built Zoom plugin, which lives in Anthropic's knowledge-work-plugins repository. The pattern classes recording and management controls as host-only features, and it has the app apply them conditionally. This is the third and final step of the start (host) flow, coming after the backend resolves the host token (`ZAK`) and role-aware signature and after the app runs the start flow and validates host privilege errors. The attendee join flow contains no such step.